**Q: My understanding is that `apiKey` is the identifier you pass for every Zoom Contact Center channel on Android, chat and video included. Correct? My chat window won't open.**

No, and that mix-up would explain the symptom. The Contact Center Android troubleshooting guide in the Zoom plugin for Claude, a partner-built plugin in anthropics/knowledge-work-plugins, says that a video or chat UI that does not open is caused by the wrong identifier type in `ZoomCCItem`.

The guide splits the two identifiers by use. `entryId` goes with chat, video and ZVA. `apiKey` goes with scheduled callback and campaign. Since you are opening chat, your `ZoomCCItem` needs an `entryId`. Keep `apiKey` for a scheduled callback or a campaign.